Which Claude product did this come from, which model was asked, and what was said? A developer at a sailing equipment retailer wants those three answers in each log line of the service that approves staff requests.

A prompt frame from Inference hooks (Claude Enterprise organizations only) gives them to the AI security server, the HTTPS service that returns verdicts. An excerpt:

```json
{
  "source": { "application": "claude-ai", "client": "web" },
  "model": "claude-sonnet-4-5",
  "messages": [
    {
      "role": "user",
      "content": [{ "type": "text", "text": "Summarize the attached report." }]
    }
  ]
}
```

In `source`, `application` is the Claude product and `client` is the kind of app. `model` is the public model identifier for the request and is null when unavailable, so the log format must accept that. `messages` is the conversation transcript up to the current model call.